Before a first request from your laptop to Claude Models on Google Cloud (Anthropic managed), check these points:

1. Does the Google Cloud project have an active subscription, and has setup of its Anthropic organization finished?
2. Is the gcloud CLI installed? Local development requires it.
3. Do Application Default Credentials exist for the identity that will call the API?
4. Do you know both your project ID and your workspace ID?
5. Has that calling identity been granted a role on the project? The role to grant is `roles/claude.user`.